An escape-room design tool does two jobs on Claude Fable 5.2: verifying that a chain of puzzles is solvable, and suggesting room names. The developer wants less deliberation spent on names and goes looking for a field that takes a fixed reasoning allowance.

That field belongs to earlier models, where extended thinking is the manual `budget_tokens` mode. Claude Fable 5.2 uses adaptive thinking: the model decides how much to think, and the mode is always on and can't be turned off.

The developer's control is the effort parameter, which steers thinking depth, latency, and cost. On the Claude API its default for Claude Fable 5.2 is `high`, so both jobs have been running at `high` with nothing set. Choosing a level per workload solves it: keep the default for puzzle verification and set a lower effort for naming.